Which import path holds each OpenTelemetry piece when tracing the Anthropic TypeScript SDK (`@anthropic-ai/sdk`) to the console? For creating and printing spans, `TracerProvider`, `SimpleSpanProcessor` and `ConsoleSpanExporter` come from `@opentelemetry/sdk-trace`. For the trace headers, `CompositePropagator`, `W3CTraceContextPropagator` and `W3CBaggagePropagator` come from `@opentelemetry/core`. Nesting SDK spans under your own relies on `AsyncLocalStorageContextManager`, found in `@opentelemetry/context-async-hooks`. Registering all of these globally uses `trace`, `context` and `propagation`, which belong to `@opentelemetry/api`.

```typescript
import { ConsoleSpanExporter, SimpleSpanProcessor, TracerProvider } from "@opentelemetry/sdk-trace";
import { CompositePropagator, W3CBaggagePropagator, W3CTraceContextPropagator } from "@opentelemetry/core";
import { AsyncLocalStorageContextManager } from "@opentelemetry/context-async-hooks";
import { context, propagation, trace } from "@opentelemetry/api";
import Anthropic from "@anthropic-ai/sdk";
```